`order=desc` reads a local session's transcript newest first in the Claude Compliance API (local sessions run on users' machines). If such a request returns a 400 with the code `transcript_page_read_limit_exceeded` in `error.details.error_code`, do not retry it. Begin a new walk, meaning one pass through the session's pages, with no `page` and either no `order` or `order=asc`:

```text
GET /v1/compliance/apps/sessions/local/{session_id}/messages?order=asc
```

Follow `next_page` until it is `null`. Messages saved from the newest-first read keep their `id`, so use `id` to deduplicate.